**Baseline's finished on my Claude API eval, and round 1 of prompt tuning is next. Does that run tell me anything about the split itself?**

It does. Compute the baseline mean for the train cases and for the test cases separately. In a sound split both halves come from the same population, so the two means should agree within noise. If they do not, re-draw the split before round 1 of the hillclimb (the iterative tuning rounds) begins. Draw the new one at random, stratified by `tags[0]`, and do not move cases around by their baseline scores, since a split must never be chosen by score.